Enterprise Data Controls is the option under which a Claude workspace remains on Anthropic-managed storage, where Anthropic keeps encrypted copies of that workspace's prompts and responses. Because of those copies, the workspace isn't on Enterprise Frontier Safeguards (EFS). EFS, which is in beta, writes Sealed Safety Data to storage the customer owns, and for that reason it is Zero Data Retention (ZDR). Where Sealed Safety Data is stored is the main difference between the two options.